**Planning questions and answers about Claude Mythos 5.1**

**How long can a project count on the model?**
Retirement of Claude Mythos 5.1 will come no sooner than September 1, 2027, one year after its release on September 1, 2026. The status is Active (verification required).

**How recent is its knowledge?**
June 2026 is both the training data cutoff and the reliable knowledge cutoff of Claude Mythos 5.1. The second term names the date through which the model's knowledge is most extensive and reliable.

**How much text is 1M tokens?**
Expect about 555k words, or 2.5M Unicode characters, on the current Claude tokenizer, which was introduced with Claude Opus 4.7. Models that predate it fit around 750k words into the same 1M tokens, so older word-count estimates are too generous.

**Does the 300k output beta apply?**
Claude Mythos 5.1 is not on the list of supported models. The `output-300k-2026-03-24` beta header raises output to as much as 300k tokens on the Message Batches API for Claude Opus 5.5, Opus 5, Opus 4.8, Opus 4.7 and Opus 4.6, for Claude Sonnet 5.5, Sonnet 5 and Sonnet 4.6, and for Claude Haiku 5.5.

**Where does `budget_tokens` fit in?**
It belongs to extended thinking, the manual thinking mode on earlier Claude models. Claude Mythos 5.1 has always-on adaptive thinking, where the amount of thinking is left to the model and guided by the effort parameter.